Nadia has a Model Context Protocol (MCP) server exposing her lab's tools, prompts and resources. To use them with Claude from Python, she has written a pile of conversion functions that reshape each MCP object into what the API expects, and she is tired of maintaining them.

The Anthropic Python SDK ships MCP helpers that do this job. They convert MCP types to Anthropic API types, which cuts the boilerplate for tools, prompts and resources. They require Python 3.10+ and an install extra:

```
pip install anthropic[mcp]
```

The helpers live in `anthropic.lib.tools.mcp`:

```py
from anthropic.lib.tools.mcp import async_mcp_tool
from anthropic.lib.tools.mcp import mcp_message
from anthropic.lib.tools.mcp import mcp_resource_to_content
```

`async_mcp_tool` handles tools for the async client (`mcp_tool` for the sync client), `mcp_message` converts prompt messages, and `mcp_resource_to_content` turns a resource into message content.